A platform engineer at a clinical software company wants an AI teammate in Slack that can look at code and open bugs when someone reports a problem. She doesn't want the same setup to expose patient charts or messages.

Access bundles in Claude Tag (beta), Anthropic's product that brings Claude into Slack, handle this split. An access bundle lets a team connect data sources such as its codebase and issue tracker in one channel, while the EHR (electronic health record), clinical systems, and patient communications remain inaccessible. She would connect the repository and the tracker to her engineering channel and leave the clinical systems out. The separation matters because, as of Anthropic's September 14, 2026 article, Claude Tag wasn't yet covered by Anthropic's Business Associate Agreement.